**Which tools does the Concentriq LS plugin give Claude for images?**

The Concentriq LS plugin, which connects Claude to pathology images in Concentriq LS, provides these image tools: `list_images`, `get_image_metadata`, `get_image_region`, `get_associated_image` and `get_viewer_urls`. As their names indicate, they list images and fetch an image's metadata, an image region, an associated image, and viewer URLs. Viewing images is one of the capabilities that the plugin's Claude marketplace listing describes, alongside searching, creating annotations and reading AI analysis results. That listing also states that Claude only works with images the user already has access to under existing Concentriq permissions.